A Google OAuth 2.0 access token is the credential for Claude Models on Google Cloud (Anthropic managed), the Claude API that Anthropic runs and that you reach through a Google Cloud project. Each request carries the token in this header:

```text
Authorization: Bearer <Google access token>
```

The token's scope is `https://www.googleapis.com/auth/cloud-platform`. API keys aren't used on this offering, and the Claude Console won't let you create them for the Anthropic organization that setup creates.